**Error says my bucket can't store Cases and transcripts. I thought only buckets with fixed role names had that trouble?**

Buckets without fixed role names can also be refused under **Safety Case and Transcript storage** in Enterprise Frontier Safeguards (beta). Fixed names are ones such as `anthropic-efs-ingest`. For a bucket that doesn't have them, the usual remedy is to fix whatever the failed checks list and save the workspace again.

Your message is one of three exceptions that go to your Anthropic account team:

* The message says that the bucket can't store Cases and transcripts.
* The message says that storage can't be attached for transcripts yet.
* The only failed check starts with "Another organization's External Storage".